`client.beta.webhooks.unwrap()` needs no explicit key argument when `ANTHROPIC_WEBHOOK_SIGNING_KEY` is set, because the Anthropic SDK reads that environment variable automatically. The variable holds a value in the form `whsec_...`, and its purpose is webhook signature verification. In Claude Managed Agents self-hosted sandboxes it is relevant only if you use webhook-driven wake, where a webhook prompts your worker to act. It is a different credential from the environment key, which covers the work queue.

```bash
export ANTHROPIC_WEBHOOK_SIGNING_KEY="whsec_..."
```